**Q: I'm new to Claude, and I just learned that the API has its own versions. I never picked one in my Python code. Which one are my calls using?**

Your installed SDK determines it. Every request to the Claude API uses an API version, which is separate from the version number of the `anthropic` package. With the Anthropic Python SDK, requests use the API version that was current when your SDK's major version was released. The major version is the first number in the package version, such as the 2 in 2.0.0. For example, SDK version 2.0.0 is the first to use API version `2026-10-21`. To see which SDK version you're running, print it:

```python
import anthropic

print(anthropic.__version__)
```